Kofi has written a combined agent for a university admissions helpdesk. He is unsure whether to delete the two old agents now and what the dispatcher in front of them should see.

Anthropic's single-agent-loop-kit answers both questions in its step for merging two subagents. The router, which sends requests to specialists, gets one entry instead of two, and the rules about calling one agent before the other are deleted. The old pair's code and prompts are not deleted yet. They stay in the repo, out of the router's sight, until the person says keep. The variant that gets scored offers only the merged agent, so Kofi's eval run measures the new agent and not a mix of old and new. Deletion of the old pair comes after the merge is kept.